**My slow async tool sometimes can't even launch. I haven't sent a running result yet, so what do I tell Claude?**

Answer the call with a `tool_result` whose `status` is `failed`, and keep the loop alive. The same rule covers a quick tool that fails. In a Python Messages API loop like the tutorial's on `claude-opus-5-6`:

```python
{
    "type": "tool_result",
    "tool_use_id": call.id,
    "content": "api: the test run could not start.",
    "status": "failed",
}
```

Letting the error end the loop costs you Claude's response and any late results (final outputs of background calls) that were about to go out. The calls those results belong to stay `running`, and sending the conversation again can return the `unexpected tool_use_id` error.